**Which number do I report after hill-climbing?**

*I fixed most of the failing cases I was studying in my Claude-powered app's eval. That gain is my result, right? I want to send it to my team.*

No. Gains on the cases you read while iterating are part of the process and are not the outcome. When you hill-climb, that is, improve the app over repeated runs of a fixed eval, the number that matters at the end is the test-set delta versus the starting point. In plain terms, compare the app's final score on the test set with the score it had there before your first change. Send your team that difference. The `/claude-api hillclimb` workflow uses the same standard, because scoring on the cases you tuned on is a way of fooling yourself.